**Telling the Spring AI chatbot how to start Brave Search over stdio**

The Java Spring AI chatbot reaches Brave Search through a Model Context Protocol (MCP) server that is started with `npx`, using the flag `-y` and the package `@modelcontextprotocol/server-brave-search@0.6.2`. That server receives `BRAVE_API_KEY`, a secret to keep secure, through its environment settings. All of these launch details sit under the `mcpServers` key of a file called `mcp-servers-config.json`:

```json
{
  "mcpServers": {
    "brave-search": {
      "command": "npx",
      "args": ["-y", "@modelcontextprotocol/server-brave-search@0.6.2"],
      "env": {
        "BRAVE_API_KEY": "<PUT YOUR BRAVE API KEY>"
      }
    }
  }
}
```